**`refresh_token_expires_in` and the fields it travels with**

`refresh_token_expires_in` reports the number of seconds until `refresh_token` expires, and it is absent whenever the response has no `refresh_token`. In the token response for signing in with Claude, a Beta Service, `refresh_token` is itself returned only when the sign-in included `offline_access`. A third field is conditional too: `id_token` comes back only when `scope` includes `openid`.